Traced backward, a Claude reply shown in a browser reveals every stage that produced it on Amazon Bedrock. The browser got the reply from the application's server, which got it from AWS Bedrock as an assistant message. A model generated the text, selected by the model ID that the server's Bedrock client sent together with the user message. The server had that message because the user submitted it in the web interface. Read in the forward order, these stages make up the request flow of a typical Bedrock chat application.